Apple's quarterly reports can be read by Claude Haiku 5.5 at the same time instead of one after another, each with identical instructions. A one-argument wrapper fixes the shared prompt: `process_pdf(pdf_path)` returns `extract_info(pdf_path, haiku_prompt)`, where `extract_info` makes the Claude API request for one file. Mapping that wrapper over the file list collects all results:

```python
with ThreadPoolExecutor() as executor:
    extracted_info_list = list(executor.map(process_pdf, pdf_paths))
```

The concurrency comes from Python's `ThreadPoolExecutor`, as used in "Using Haiku as a sub-agent", published in the Claude Cookbook on March 13, 2024.